**Terraform or the API: which one handles each organization webhook task**

In the Anthropic Terraform provider (`anthropics/anthropic`), `anthropic_beta_organization_webhook` represents a webhook endpoint, meaning an HTTPS URL that receives signed event requests. Some tasks for that endpoint belong in Terraform, and others can be done only through the API.

| Task | Where | How |
|---|---|---|
| Set a short label or notes | Terraform | The optional `name` and `description` strings |
| Clear the label or notes | Terraform | Set the argument to `""` |
| Bring an existing endpoint under management | Terraform | `terraform import` with the endpoint's ID |
| Obtain the signing secret | API | Regenerate it and store the result |
| Disable an endpoint | API | Terraform does not change `state` |
| Enable an endpoint again after the API disables it | API | Terraform does not change `state` |

Clearing has its own row because deleting `name` or `description` from the configuration leaves the current value in place. The empty string is what clears it.

An import looks like this:

```shell
terraform import anthropic_beta_organization_webhook.example_beta_organization_webhook '<webhook_endpoint_id>'
```

On the API side, the signing secret is absent from the resource's attributes, which is why Terraform does not store it. Once the endpoint has been created, call `POST /v1/organizations/webhooks/{webhook_endpoint_id}/regenerate_signing_secret` with the resource's `id`, and keep the value in the response.

The `state` attribute is read-only. It reports whether deliveries are sent to the endpoint, as either "enabled" or "disabled".